**Hey folks, newbie here. Claude greets me with a friendly line or two before the content I asked for. Is there a way to jump right to the content?**

There is, depending on your model. The technique is prefilling: after your user message, you write the first piece of the format you want in the `Assistant` turn. Claude carries on from that text, which bypasses the preamble and enforces your structure. For an XML report, the prefilled turn could be:

```xml
<report>
    <summary>
        <metric name=
```

Check which model you're calling first. Claude 4.6 and later models don't support prefilling, and Claude Mythos Preview doesn't either. On those, put your format requirements in the system prompt, or use structured outputs if the model supports it.